**Q: Who is TRY, and which Claude product do they use?**

TRY is Norway's largest communications group, according to Anthropic's customer case study about the company. It works in advertising and marketing and has 400+ creative professionals. The product it adopted is Claude Enterprise. Anthropic's case study files TRY under the professional services industry, gives its location as Europe, and says the group uses Claude Enterprise to turn routine tasks into strategic opportunities so that its creative staff can focus on work for clients. The case study also calls TRY Norway's leading advertising and marketing group.